**Withheld instructions in the Compliance API**

The Compliance API on Claude Platform includes a user preferences endpoint, which is in beta. On January 5, 2027, this endpoint started withholding the saved instructions of some members. The change concerned some members and not all of them, so code that reads the endpoint shouldn't assume saved instructions will be returned for every member.